**Opting in to project tags on each Admin API call**

Developers who work with tags on projects through the Claude Admin API are using a beta feature, and the opt-in happens per request. Sending it once doesn't cover later calls: each project tags request has to carry the beta header itself. A missing header is one reason that all such calls can fail with `404`. The value to send is `ce-project-tags-2026-10-09`.